Phase 1 of the datapack-builder skill's workflow is called Document Processing and Data Extraction. The skill, from the Investment Banking plugin in Anthropic's financial-services repository, builds Excel data packs, and this opening phase has five steps:

- Step 1.1: Analyze source data
- Step 1.2: Extract financial statements
- Step 1.3: Extract operating metrics
- Step 1.4: Extract market and industry data
- Step 1.5: Note key context